A startup's only operations person is busy with a product launch and is tempted to postpone some Claude updates until spring. Her reasoning is that if something breaks, an error message will tell her what to fix.

Anthropic's notice of December 18, 2026 warns against counting on that. Auto mode will require server-side safety checks from February 16, 2027, and client-side checks will stop working. Users who haven't made the required updates by then may lose access to auto mode. Scripts, CI jobs and runners may also fail, and in some cases they may fail without a clear error.

Since a failure might not explain itself, the updates to Claude Code, Claude Desktop, gateways, SDKs, GitHub Actions and self-hosted runners are best finished before February 16, 2027.